**Q: Auto-update is on for my marketplace, and the other plugins from it get new versions. One never does. Why would Claude Code skip just that one?**

Look at that plugin's entry in the marketplace. Claude Code's auto-update skips any plugin whose marketplace entry declares a `headersHelper` command. This rule is per plugin, so it applies even when the marketplace as a whole has auto-update turned on, which matches what you describe. If the entry has no `headersHelper`, another cause to check is a pinned version: a manifest that fixes `"version": "1.0.0"` keeps users on the cached copy until the author changes that string.